**Three principles for AI Fluency assignments**

Claude Academy's Teaching AI Fluency course includes a lesson for educators called "Designing assignments for AI Fluency." Its subject is coursework that does two jobs at once: students develop AI Fluency by doing the assignment, and they demonstrate it in what they hand in. The lesson names three key principles that effective assignments of this kind emphasize, which are authenticity, iteration, and pedagogical transparency.

*Authenticity* concerns what students are asked to do. An authentic assignment mirrors real-world AI collaboration, meaning that it resembles the way people in the educator's field work with AI. It is built around genuine problems, and specifically around problems where partnership with an AI adds value.

*Iteration* concerns how the work unfolds. The educator builds opportunities for refinement into the assignment, and those refinements showcase the student's growth. An assignment with one attempt and no chance to revise offers no such opportunity, while one that asks students to return to their work and improve it lets the change between versions be seen.

*Pedagogical transparency* concerns what students are told about assessment. The educator is clear that the process of collaborating with AI is being assessed, and that the outputs are only part of what is examined. A student who knows this understands that the way they worked with the AI counts alongside the finished piece.

An educator can turn the principles into three checks on a draft assignment. Does the task look like AI collaboration as it occurs in the field? Do students get a chance to refine their work? Have students been told that the collaboration process is assessed as well as the outputs?